**Q: Meeting SDK for Web, error 4011 when joining a meeting hosted by another account. Cause?**

Error 4011 (NOT_ALLOW_CROSS_JOIN) means a cross-account join was blocked. It happens when your app isn't published on the Zoom Marketplace and tries to join meetings outside your own account.

The Zoom plugin's error-code reference, in Anthropic's knowledge-work-plugins repository, offers three alternative solutions:

1. Publish the app on the Zoom Marketplace.
2. Join only meetings within your account.
3. Use an OBF token (App Privilege Token) for authorization.

Since your goal is to join another account's meeting, the second option doesn't serve you, which leaves Marketplace publication or an OBF token.